Somewhere in his task manager, a high school band director wrote down a reminder about repairing a tuba. He cannot recall where he filed it, and scrolling through every list between classes is not practical.

He uses Things, so the Things (AppleScript) extension for Claude Desktop has tools that fit the problem. It includes three search tools, `search_todos`, `search_advanced` and `search_items`, and it also has a tool called `show_item`.

Because the lost reminder is a to-do, `search_todos` is the name that matches his need most directly, and `search_advanced` and `search_items` are the other two search options. `show_item` is a separate tool, named for showing an item. All four belong to the 21 tools on the extension's Claude marketplace listing, and the extension works with Things through AppleScript automation.